**Does a Bedrock platform need a different way to qualify EFS customers?**

No separate method exists for Amazon Bedrock: qualifying an end customer for Enterprise Frontier Safeguards (EFS) matches the process on Claude Platform. The search for the customer happens on the platform's own systems, in a downloaded copy of Anthropic's newest eligibility list. To learn which list is newest, Python code asks the Anthropic SDK's beta method `client.beta.user_profiles.eligibility_lists.list` for one result under the `efs_edc_20261119` policy and reads its ID:

```python
page = client.beta.user_profiles.eligibility_lists.list(
    policy="efs_edc_20261119",
    limit=1,
)

for version in page.data:
    print(version.id)
```